**Why joining by link is on, off or missing in a Claude organization**

An admin of a newly created Claude Team organization will find joining by link already switched on. On an Enterprise plan that doesn't use SSO, the same option exists but stays off until someone enables it. An organization that uses SSO has no such option at all. These three states are the availability rules for Claude's invite links, the shared links that replace one-by-one email invitations.